**`threading.Thread` targets `confirm` and `run`**

`confirm` and `run` each get a background thread in the Python reference client for Claude Managed Agents with async tools, so the event loop keeps reading. `confirm` obtains and sends an approval decision, and `run` executes a custom tool.

```python
threading.Thread(target=confirm, args=(event,), daemon=True).start()
threading.Thread(target=run, args=(event,)).start()
```

The single differing argument sets the behavior at shutdown. The program stays alive until a tool on a plain thread has finished, whereas an approval that nobody has answered, running as a daemon thread, doesn't delay the exit.